**MCP tunnel requests fail right after a change under Certificates**

If requests on a Claude Enterprise MCP tunnel install begin failing the moment an Owner revokes an entry under **Certificates**, check whether that install still relies on the revoked certificate authority (CA). There are two ways out: have an Owner add the same CA back to the tunnel, or replace the CA. This immediate failure is the effect of CA revocation, and it reaches every install that hasn't yet moved off the revoked CA.